A developer at a payments startup is ready to launch agents on a language port, but a teammate asks how they will know when it is finished. He points to their existing tests, and she notes that half of them call private helper functions.

Anthropic's code migration guide, published July 16, 2026, treats this as a prerequisite. Before starting, a team needs a strong judge, meaning a way of evaluating whether the code is correct. Without one, there is no exit condition and no measure of success. The judge must be able to evaluate both the original code and the target code on equal terms. Her concern matches the guide's warning: test suites written in the original language often depend on internal functions that won't exist in the target code, so they cannot always serve as is.